**Q: Our legacy system has barely any tests, the few we have are flaky, and monitoring is minimal. How can we possibly certify agent-written changes to it?**

Your situation is common: Anthropic's guide "How to prepare for AI-driven code modernization projects" (September 23, 2026) notes that older systems often have thin test coverage, flaky tests, and little telemetry. Identifying those gaps is part of defining the certificate, the set of conditions every modernization change must meet. If a strong certificate will be difficult to support, the guide says one of the most useful things to do at that step is to use Claude to build the missing evidence. Its examples are standing up a prod-parallel setup, building a replay harness, and writing more tests.